`sources.instructions` is a read-only list on `anthropic_beta_claude_tag_slack_channel`, the Anthropic Terraform provider's resource for a Slack channel set up for Claude Tag. It contains every settings level, meaning every place a setting can come from, that contributes text to the channel's `instructions` for Claude. Entries run broadest first, which is the order in which their text is joined. The list is empty when no level contributes any text.